**How does Claude pick which Agent Skill to use? Does it read through each `SKILL.md` file to find a match?**

Claude matches the request against one field: the `description` in the Skill's YAML frontmatter. The body of `SKILL.md`, which holds the Skill's main instructions, enters context only after the Skill has been triggered, so that text isn't what the request is matched against.

Since the description drives the decision, it needs to carry two pieces of information. The first is what the Skill does, such as extracting text and tables from PDF files. The second is when to use it, such as when the user mentions PDFs, forms, or document extraction. Write both into the `description` of every Agent Skill you create.